The moderator of an online forum for startup employees notices an account repeatedly advertising a way to buy into Anthropic. She removes the posts but wants the company itself to know. While she is at it, she considers adding an unrelated question about her Claude account to the same message.

Anthropic keeps an email inbox for concerns about someone claiming to sell Anthropic stock or marketing access to Anthropic equity. The address appears in the Claude Help Center article "Unauthorized Anthropic stock sales and investment scams," under "Report concerns." The forum advertiser is the kind of case the inbox exists for, so she can email her concern there. The account question does not belong in that message, because the inbox is monitored only for emails related to stock inquiries.